Standing instructions to delegate are lines that tell a model to hand work to subagents, the helper agents it can start during a task. They can live in three places: system prompts, skills, and agent files. Before migrating to Claude Fable 5.2, a developer should read through those files. If testing shows that Claude Fable 5.2 delegates too much, the lines that are no longer needed should be removed.